**What does a `[runner:warn]` about "auto mode's server-side safety check" mean?**

In a Claude Code self-hosted runner's log, a `[runner:warn]` line containing `auto mode's server-side safety check` reports that a model request asked for the server-side classifier review and either failed or came back without it. The line prints its own advice, and that advice is what to follow.

It's one of two warnings to look for when a test session leaves no `auto mode server check` line; the other contains `Claude Code started without`. Search for both across everything logged since the runner last started. Testing the review this way takes Claude Code v2.1.341 or later on the runner and in the session. Self-hosted environments are in public beta on Team and Enterprise plans.